A math homework helper answers routine questions with Claude Sonnet 5.6 and hands hard proofs to Claude Opus 5.6 partway through a chat. At the handoff, the developer plans to rewrite the earlier exchange into a tidier form, assuming that a different model means a fresh start.

That plan conflicts with the append-only rule, which Claude Sonnet 5.6 and Claude Opus 5.6 share. When a thinking block is sent back, the Claude API checks that the `system` prompt, `tools`, and messages before it haven't changed. By default, a failed check returns a "bound to a different conversation" 400 error. Changing models doesn't lift the rule: earlier turns must stay unchanged when a conversation switches models, too.

At the handoff, the helper should set the model to `claude-opus-5-6`, resend the existing history untouched, and add anything new at the end.